**Which request fields does the migrate skill rewrite for Claude Opus 4.7?**

*Legacy code: `top_p`, `top_k`, a fixed thinking budget, and an assistant prefill. I expected only the model name to change.*

More than the name changes. `/claude-api migrate`, the model-migration subcommand of the `claude-api` skill, handles breaking parameter changes. For Claude Opus 4.8 and Claude Opus 4.7 it removes `temperature`, `top_p` and `top_k`. It also converts a budgeted thinking configuration to adaptive thinking:

```text
thinking: {type: "enabled", budget_tokens: N}  →  thinking: {type: "adaptive"}
```

Your prefill, meaning assistant-message text that you supply to begin Claude's reply, is covered too. The skill converts such patterns to structured outputs where applicable.